Every offer at a mid-sized manufacturer sends an HR generalist on three errands. She looks up the pay range for the job, confirms that the position was approved, and copies in the benefits. All three answers live in the company's HRIS, its human resources information system.

The `/draft-offer` skill in Anthropic's HR plugin (`knowledge-work-plugins` repository) refers to that tool by the placeholder `~~HRIS`. If it is connected, the skill tells Claude to pull comp band data, meaning the pay range, for the level and role, to verify headcount approval, and to auto-populate benefits details. These steps depend on the connection. Without it the command still works standalone, like all the plugin's commands, using the context and details she provides. The skill points to `CONNECTORS.md` for checking which tools are connected.